Text that outsiders can change should not land where Claude reads it as an instruction. Consider a repository instruction file that many contributors edit and that the user would not expect Claude to trust; stored memory of that kind is treated the same way. A system message would make it the developer's command, and a user message's text is also excluded, as is `system` in new conversations. From the first version onward, its only place is a `tool_result` block.